**Is an MCP tunnel's TLS end to end, from the user's app to my server?**

I'm reviewing our Claude Enterprise setup. I'd also like to know whether a routing bug could send our traffic to a different company.

**Answer:** It isn't end to end. The TLS session covers a single hop, between Anthropic and your proxy, which carries the MCP requests and the credentials inside them.

On that hop, a system that merely forwards or logs traffic, such as Anthropic's content delivery network (CDN), can't read the requests or their credentials. A routing fault also can't deliver a request to another customer's proxy.

The other two hops fall outside the session. The CDN can read tool data between a member's app and Anthropic, and an `http://` route is unencrypted from proxy to server.